Elena runs two projects at once, a drug trial in several countries and a device study, and needs to know which agency reference numbers belong on each cover page, especially since none has been assigned yet.

The Step 2 Clinical Protocol Foundation subskill of the clinical-trial-protocol skill, a Claude Code skill in Anthropic's `anthropics/healthcare` repository, sets the regulatory identifiers by trial type. Drugs get an IND number, devices get an IDE number, and an international trial gets a EudraCT number:

```
**IND NUMBER:** [TBD or if known]
**IDE NUMBER:** [TBD or if known]
**EudraCT NUMBER:** [TBD or if applicable]
```

Elena's drug protocol would carry the IND and EudraCT lines, and her device protocol the IDE line. Items not yet determined are marked with the placeholder [TBD].